The comparable company table in the initiating-coverage skill's valuation reference (equity-research plugin, Anthropic's anthropics/financial-services repository) lists each peer's valuation multiples alongside figures such as revenue growth and EBITDA margin. To select multiples from it, the reference gives four adjustments: remove outliers, typically those more than 2 standard deviations away; consider the median instead of the mean, since outliers affect it less; weight the multiples if some peers are more comparable than others; and adjust for differences in growth, margins and risk.